Marco is building an internal form that lets teammates add a certificate authority's certificate to a tunnel. He wants to mark each request header as either mandatory or optional, so he needs to know which is which.

His form will call Create Tunnel Certificate in the Claude API, `POST /v1/tunnels/{tunnel_id}/certificates`. The `anthropic-beta` header is the one he can't skip: the endpoint is in beta, and requests must send `mcp-tunnels-2026-06-22` in it. Two further headers, `anthropic-version` and `anthropic-workspace-id`, are optional strings. A request that sets the version along with the beta value would include these lines:

```
anthropic-version: 2026-10-21
anthropic-beta: mcp-tunnels-2026-06-22
```

Marco can hard-code the beta header and leave the other two as optional inputs. The endpoint is part of the Tunnels API, which is in research preview and may change without a deprecation period.